**Decision guide: what is safe to delete or start around a self-hosted Claude Managed Agents restore**

Several actions in backup and restore work for self-hosted Claude Managed Agents destroy data. These questions help you decide when to take each one.

**Can I start the sandboxes yet?** Only after you have saved the `/workspace` files that matter. Any session created after the backup loses its `/workspace` files for good at this step, whether or not idle cleanup is off.

**Can I drop the `_upgraded` database?** After a restore, this database is where the writes that clients made between the backup and the restore still live. Keep it while there is any chance you need those records, because deletion is permanent. When you are certain, on Kubernetes connect as a database administrator to the `postgres` database and run:

```sql
DROP DATABASE <database>_upgraded;
```

On Docker Compose, go to the old Compose directory and run:

```bash
docker compose exec -T postgres sh -c 'psql -U "$POSTGRES_USER" -d postgres -c "DROP DATABASE ${POSTGRES_DB}_upgraded"'
```

**Can I drop the `_restored` database from a backup test?** Yes. A backup test loads the backup into `<database>_restored` beside the running deployment, passes if the load reports no error, and ends by deleting that database.

**Can I start a server on that test database to look around?** No. The backup's unfinished turns would execute again, with real calls to your inference provider and your MCP servers. Files API users face a further risk: the server could delete their stored files.